**Anthropic's limits on personal data in training sets**

Anthropic uses personal data found in its training data for a single purpose: helping its models, such as Claude, learn about language and how to understand and respond to it. Four uses are ruled out. Anthropic does not use such data to contact people, to build profiles about them, or to try to sell or market anything to them, and it does not sell the information itself to any third party.